Keeping the vendor list current is part of Marcus's job at an architecture firm: for each tool, he records who hosts it and whose terms apply. When designers asked to try Anthropic's models through Microsoft's assistant, he assumed the entry would simply read "Microsoft" in both columns.

That entry would be wrong. According to Anthropic's September 24, 2025 announcement of Claude in Microsoft 365 Copilot, Anthropic models are hosted outside Microsoft-managed environments and are subject to Anthropic's Terms and Conditions. Users choose the models from within Microsoft's products, which at launch meant Claude Opus 4.1 in the Researcher agent and both Claude Sonnet 4 and Claude Opus 4.1 in Copilot Studio, but the hosting lies outside what Microsoft manages. Marcus would note that hosting condition and list Anthropic's Terms and Conditions as the applicable terms.